**`agent_with_overrides` in Claude Managed Agents**

`agent_with_overrides` is one form of the `agent` field on a CreateSession request in Claude Managed Agents (beta, header `managed-agents-2026-04-01`). It lets a single session override five settings of the agent it references: `model`, `system`, `tools`, `mcp_servers` and `skills`. These overrides are session-local. Outside this form, the five fields live on the agent object and are not set on the CreateSession request.

```json
{
  "agent": {
    "type": "agent_with_overrides",
    "id": "agent_abc123",
    "system": "Focus on the auth module.",
    "skills": [{ "type": "anthropic", "skill_id": "xlsx" }]
  },
  "environment_id": "env_abc123"
}
```